For UI issues, Anthropic's article "How to scale agentic coding across your engineering organization" recommends taking screenshots and describing precisely what is wrong. Its example contrasts "the login button extends 20 pixels beyond the container border on mobile screens" with the vague "the button looks weird." The article also asks developers to state expected versus actual behavior clearly when asking an AI coding tool for help.